**Asking workforce and HR questions without switching applications**

Staying in a single application while asking about a workforce is the purpose behind one Paycor integration for Claude. A user writes in ordinary language and can cover three kinds of request: workforce questions, questions on HR functions, and guidance for supported administrative tasks. None of these calls for leaving Claude or moving to another application. The plugin that provides this is Paycor WISE Assistant.